One hour of time to live for a Claude API prompt cache entry is expressed in Ruby with the string `"1h"`. The cache type stays `"ephemeral"`; only the duration is added. In the Anthropic Ruby SDK, that string is the value of the `ttl:` key within the `cache_control` hash, shown below on the last block of a system prompt.

```ruby
message = client.messages.create(
  model: :"claude-opus-5-6",
  max_tokens: 16000,
  system_: [
    { type: "text", text: long_system_prompt, cache_control: { type: "ephemeral", ttl: "1h" } }
  ],
  messages: [{ role: "user", content: "List the main topics" }]
)
```